Processing protected health information (PHI) closes off one Claude Platform beta, with or without a Business Associate Agreement (BAA) signed with Anthropic. Accepting its terms opens access only for organizations that process no PHI. The service is not HIPAA-eligible and a BAA doesn't cover it, so workspaces that use it must never be sent PHI. The beta is Enterprise Frontier Safeguards (EFS), the Zero Data Retention offering for Claude's most capable models.